**Can I strip thinking blocks from Claude Sonnet 5.5's earlier replies to save input tokens?**

Don't. On models with preserved thinking, which include Claude Sonnet 5.5, Claude Haiku 5.5, Claude Opus 5.5 and Claude Fable 5.2, return each assistant turn exactly as you received it. Removing the thinking blocks can make the request fail, or it can cost you more output tokens.

Compaction is a special case. If you keep some turns after a compaction's summary, those turns have separate rules for when their thinking goes back and when it must be removed, and a request can still fail. Consult Anthropic's "Compaction and preserved thinking" guidance before deciding how to handle them.